A developer at a small logistics firm has built an internal assistant on the Claude API using Claude Opus 5, and she wants to know whether there is an alternative to standard speed and what it would cost before she asks her manager for budget. The option she is looking for is fast mode. Anthropic made fast mode available for Claude Opus 5 on the Claude API as a research preview. Its price is $10 per million input tokens and $50 per million output tokens.

To estimate spending, she multiplies her expected volume by those rates. A month with 2 million input tokens and 1 million output tokens in fast mode on Opus 5 would come to $20 plus $50, or $70. Her request to the manager should also note that the feature is in research preview.